**Q: How much text actually fits into Claude Fable 5 or Claude Mythos 5? I'm sizing document batches using numbers from an older model.**

At their June 9, 2026 launch, both models supported a 1M token context window by default and up to 128k output tokens.

Be careful converting that into pages of text. Claude Fable 5 and Claude Mythos 5 used the tokenizer (the component that splits text into tokens) introduced with Claude Opus 4.7. Against models before Claude Opus 4.7, identical text produced roughly 30% more tokens. If your numbers come from one of those earlier models, each document takes a larger share of the window than your figures suggest. The 30% is approximate, since the exact increase depends on the content and workload shape.